A plant manager preparing for the morning meeting reads a likely cause for a lathe stoppage. Before repeating it as fact, she needs to know whether anyone at the machine has verified it.

The `diagnosis_state` field answers that in the downtime record contract of the claude-for-manufacturing plugin, from anthropics/claude-plugins-official. It is a required enum with three values: `advisory`, `technician_confirmed` and `superseded`. Its purpose is to keep advice labelled as advice. Chain 4, which runs from the `breakdown-diagnosis` skill to `daily-production-report`, pauses at a human working a physical machine, and the diagnosis is advisory throughout. The contract says a report presenting an unconfirmed leading cause as the reason for the stoppage asserts something no one verified. For its worked example, the report must give the leading cause with its confidence and `advisory` state stated:

```yaml
leading_cause_confidence: medium
diagnosis_state: advisory
```